Daniel lets Claude Code run commands across a monorepo on his Mac. The sandbox, which limits what those commands can access, allows reads of the project folder, but he wants the `.env` files scattered through it left unread. He wonders which rule wins when a denied file sits inside an allowed folder.

A wildcard read-deny rule answers this:

```
**/.env
```

Claude Code 2.1.236 (August 19, 2026) changed the sandbox on macOS in three ways for such rules. They began taking precedence inside allowed read regions, so Daniel's deny pattern beats the allowance for the project. They began covering the contents of any directory they match. They also could no longer be bypassed by renaming the denied file. The change was reported for macOS, so Daniel checks `claude --version` for 2.1.236 or later before relying on it.